To get type-safe calls from Zoom's OpenAPI specs, a developer has to run code generation, and the result reaches only about 103 endpoints from files marked deprecated (2018). The partner-built Zoom plugin for Claude sets out this limitation in its OpenAPI reference in anthropics/knowledge-work-plugins and names an alternative with full API coverage, active maintenance and TypeScript support built in. That alternative is Zoom Rivet, the official client library for the Zoom API.